# Worked example: auditing six hundred recipe files with Claude Managed Agents

A cooking site wants one CSV that lists, for each of six hundred recipes, the total cooking time and any ingredient missing from the steps. The work runs on Claude Managed Agents, where one run of an agent is a session.

**Kickoff.** The job yields a single checkable dataset, so the session starts with an outcome and a rubric. A conversational kickoff would suit a chat surface, human-in-the-loop steering or a stream of requests, where no outcome is set per answer.

**Rubric.** The harness grades the work against the rubric and iterates, so every criterion must be explicit and gradeable by itself. The site has no rubric, so a starter is drafted from the job description, to be tuned later:

- The CSV has one row per recipe.
- Each row has a numeric `minutes` column.
- Each flagged ingredient is named in the row.

"A careful audit" was dropped because it cannot be graded independently.

**Many pieces.** Repeating one step across many items is a typical case for dynamic workflows, the feature for jobs that use more than one agent. The agent config gains:

```yaml
multiagent: {type: "multiagent_20261001", workflows: {type: "enabled"}}
```

The system prompt gets a matching line: "Use a workflow run when the same check applies to many recipes." Every agent in a run uses tokens, so the session is given a budget. With five recipes, or with a request to keep the agent's cost down, workflows would stay off.

**Model.** The config uses `claude-opus-5-6`, the default choice. `claude-fable-5-2` (Claude Fable 5.2) is picked for the hardest long-horizon work, and this audit is large but repetitive.